Dreams (research preview) and memory stores (beta) are parts of Claude Managed Agents (beta) that Anthropic names as covered by customer-managed encryption keys (CMEK) on Claude Platform. For memory stores, the customer's key extends to the memories inside a store and to memory versions. The explicit mention matters, because unlisted beta and research preview features might lack CMEK coverage.